**Telling Claude what to write when a lease is silent on a detail**

*Some of my leases never mention certain terms I ask about. What should the combined summary show there, and how do I ask for it to start with the content instead of an intro line?*

Put both instructions in the final prompt of your meta-summarization, the request in which Claude merges chunk summaries into one. Anthropic's legal example ends that prompt like this:

```text
Provide the summary in bullet points nested within the XML header for each section. For example:

<parties involved>
- Sublessor: [Name]
// Add more details as needed
</parties involved>

If any information is not explicitly stated in the document, note it as "Not specified". Do not preamble.
```

Missing terms get the fixed label "Not specified". "Do not preamble." asks Claude to skip the introduction. The `<parties involved>` sample illustrates the layout: bullet points nested inside an XML header for each section.